**Q: New to Claude Managed Agents. Can I give the web tools one shared allow list plus a block list for a few exceptions?**

No on both counts. The web tools in `agent_toolset_20260401`, `web_search` and `web_fetch`, are configured through separate entries in the toolset's `configs` array, and each tool carries its own list. A filter on `web_search` doesn't cover `web_fetch`.

Within one entry you pick one kind of filter. `allowed_domains` names the only hosts the tool can reach, while `blocked_domains` names hosts it cannot reach. The two are mutually exclusive on the same entry. Different entries can use different kinds:

```json
"configs": [
  { "type": "web_search", "name": "web_search", "enabled": true, "allowed_domains": ["arxiv.org"] },
  { "type": "web_fetch", "name": "web_fetch", "enabled": true, "blocked_domains": ["ads.example.com"] }
]
```